**Result variants for advisor consultations**

Result variants are the different forms in which an advisor's answer reaches your client in Claude Managed Agents (beta), where an advisor is a second model that the agent consults. The form depends on the advisor model. With some advisor models, the agent reads the full advice while the client sees only a placeholder. During a migration, the agent's new model might pair only with an advisor of that kind. If your code reads the advice, check how consultations work before changing either model.